**New documents keep arriving. Do I have to rebuild my Claude-built knowledge graph from scratch each time?**

A full rebuild isn't needed. The Claude Cookbook knowledge graph pipeline can be updated incrementally in three steps for each new document:

1. Extract the document's entities.
2. Resolve them against the existing canonical set, meaning the deduplicated entities already in your graph. Don't resolve the new entities against each other.
3. Add only the new edges.

Entity summaries, the profiles Claude synthesizes from the documents that mention an entity, don't need regenerating on every update either. Re-summarize an entity only when its set of source documents changes materially.